**Q: The Projects tool seems to return a different shape every time. What's the clean way to narrow it in TypeScript?**

Switch on `method`. In the TypeScript Agent SDK, the `Projects` tool's output type, `ProjectsOutput`, is a union discriminated on that field, mirroring the tool's input. It has five possible values: `project_info`, `project_read`, `project_search`, `project_write` and `project_delete`.

```typescript
function describe(output: ProjectsOutput) {
  if (output.notice) console.log(output.notice);
  switch (output.method) {
    case "project_info": return output.name;
    case "project_read": return output.path;
    case "project_search": return output.rag;
    case "project_write": return output.replaced;
    case "project_delete": return output.deleted;
  }
}
```

All five variants can carry an optional `notice` string, which is why the example reads it before narrowing. The other fields depend on which method produced the result.